The trade-study-report skill in Claude for Manufacturing requires its decision memo to give a cause for every option that was not picked, and it distinguishes three cases. For a disqualified option, one that violated a hard requirement, the memo names the constraint. For an option that never won under any plausible weighting, the memo says so, per the sensitivity analysis. For an option that won under some weightings but not the stated one, the memo names where it does win, so a reviewer who weights things differently can see it wasn't ignored.